Referee reports for a youth soccer league get turned into match records, and the old code writes the opening brace of Claude's reply itself so the answer starts out as data. The developer now wants to add a schema and leave that trick in as a backup.

The trick is called message prefilling, and it is incompatible with JSON outputs on the Claude API: a request that sets `output_config.format` can't prefill Claude's response. The prefilled text has to be removed, and the schema sets the format. In the Anthropic Ruby SDK:

```ruby
client = Anthropic::Client.new

class MatchRecord < Anthropic::BaseModel
  required :home_team, String
  required :away_team, String
  required :abandoned, Anthropic::Boolean
end

message = client.messages.create(
  model: Anthropic::Model::CLAUDE_OPUS_5_6,
  max_tokens: 1024,
  messages: [{
    role: "user",
    content: "Extract the match record: Falcons hosted Rovers, played to full time."
  }],
  output_config: { format: MatchRecord }
)

puts message.parsed_output
```

The SDK derives the schema from the class and puts the typed result in `parsed_output`.